A seller who wants to know which attributes a product lacks for Amazon, Wayfair or Google Shopping can get that answer, together with the specific issues to fix, from a channel readiness audit. The audit is not limited to those three names, since it applies to any channel the seller uses. Merchkit lists this capability for its product catalog plugin in the Claude marketplace.